# Security posture glossary for new claude.ai administrators

**Security posture.** The sidebar item in claude.ai **Organization settings** that leads to a comparison between your organization's Claude settings and Anthropic's recommended security controls. It is a report: nothing in your settings changes because of it.

**Security Center.** The heading on the page that the **Security posture** item opens.

**Control.** A single recommended setting or practice; single sign-on is an example. Each one has a display name and an identifier, and every organization sees the same identifier.

**`current_value` and `desired_state`.** The value a control has now and the value Anthropic recommends. A control can have these, but not every control does.

**Attestation.** A person's recorded statement about a control: Completed, Accepted risk, or Failed (`control_failed`).

**Automatic control.** A control such as `sso_enabled`, whose result comes from automatically checking the current value against the recommended one, except when an attestation is in effect.

**Information-only control.** A control such as `allowed_invite_domains`, which is listed without a rating because it lacks a recommended value.

**Manual control.** A control whose result a person decides.

**Result.** One of four outcomes, held by every control:

- `passed`: the recommended value is met, or a Completed or Accepted risk attestation is in effect. In the Compliance API response, an automatic control attested as Completed with a failing check is `failed` instead.
- `failed`: the recommended value is not met, or the control is attested as `control_failed`.
- `not_attested`: a manual control has no attestation in effect.
- `descriptive`: no rating is given, attested or not. This covers information-only controls, controls that do not apply, and controls that could not be read.